**Q: I thought listing requirements in a Claude prompt was mostly for capping word count. Is there more I can steer that way?**

Length is only one of four things. A list of qualities the response should have, called output quality guidelines, helps you control:

- the length of the response
- its structure and format
- specific attributes or elements to include
- tone or style requirements

So the same list that keeps a story under 1,000 words can also require a supporting character, which is an element to include. In a meal planning prompt, a guideline such as "List all portion sizes in grams" fixes how information is presented. Write down whichever of these four matter to you, so Claude isn't left to decide them by interpretation.